**Q: I assumed a "theme" in Anthropic's theme-factory skill is just a color palette. Is that right?**

No, colors are only one of three parts. In theme-factory, a skill in the anthropics/skills GitHub repository, every theme includes a cohesive color palette given as hex codes, complementary font pairings for headers and body text, and a distinct visual identity suited to different contexts and audiences. Choosing a theme therefore settles the typography along with the colors. The skill states its purpose as applying consistent, professional styling to presentation slide decks, and it says that a chosen theme can be applied to any artifact.